**The `mue` table and its ingest options**

`mue` is a reference table in the fraud-detection skill of Anthropic's anthropics/healthcare repository, whose detectors cover NCCI PTP/MUE edits. Its raw file is irregular: row 1 is a multi-line quoted AMA copyright cell in Latin-1, and row 2 is the header, with an embedded newline in `"HCPCS/\nCPT Code"`. The skill ingests it with explicit columns and these options:

```
opts: {skip:2, encoding:'latin-1', strict_mode:false, columns:{…}}
```

A `select` also parses the `mai` integer out of strings like `"2 Date of Service Edit: …"`.